A RingEX Phone user may know only one detail about a coworker, such as a phone number, a job title, a department or a name. Any of those can be searched against both the authenticated user's personal contacts and the company directory, with disambiguation if the search returns several matches. The RingCentral plugin in the Claude marketplace provides this through a skill named `colleague-lookup`.